Whether the preamble that opens a patent claim is limiting is a question of claim construction, so a draft chart should leave it open until a construction order settles it. The authority cited for this in Anthropic's claude-for-legal repository is *Catalina Marketing Int'l, Inc. v. Coolsavings.com, Inc.*, 289 F.3d 801 (Fed. Cir. 2002). Where no construction order resolves the question, the repository's `/claim-chart` skill directs Claude to mark the parse with `preamble-limiting: unresolved`.